# Worked Example: Terraform for Claude Managed Agents on Amazon Bedrock

A team wants Terraform to manage an agent on Amazon Bedrock, and the agent has to use a memory store. They use the Anthropic Terraform provider, which is in beta.

**The provider block.** Their starting point was a Claude API configuration: `required_providers` naming `anthropics/anthropic` at `~> 0.3.0`, a `variable "organization_id" { type = string }`, and `provider "anthropic" { organization_id = var.organization_id }`. For Bedrock the `required_providers` part stays, `organization_id` goes, and three arguments come in:

```hcl
terraform {
  required_providers {
    anthropic = {
      source  = "anthropics/anthropic"
      version = "~> 0.3.0"
    }
  }
}

variable "aws_region" {
  type = string
}

variable "aws_account_id" {
  type = string
}

provider "anthropic" {
  platform       = "bedrock"
  aws_region     = var.aws_region
  aws_account_id = var.aws_account_id
}
```

With this platform selected, the team may use only the Amazon Bedrock resource types.

**The runtime environment.** One engineer had `AWS_BEARER_TOKEN_BEDROCK` exported, and the provider stopped. Unsetting the variable is required:

```sh
unset AWS_BEARER_TOKEN_BEDROCK
```

The team also arranges for Terraform to run under an IAM role, as an IAM user is not the identity to use here.

**The model.** On Bedrock, an agent's model is given as an inference profile ID. The team enters `us.anthropic.claude-sonnet-5-5`.

**The memory store.** An agent on Bedrock can use a memory store once the memory toolset is among its `tools`. The entry to add is keyed by its type:

```hcl
{ memory_toolset_20261030 = {} }
```

For the remaining agent arguments, the team reads the resource's page on the Terraform Registry, since the shapes can differ from API request bodies.